**Requirements of the PDF Viewer plugin**

The PDF Viewer plugin, which Anthropic publishes in the anthropics/knowledge-work-plugins repository for viewing, annotating and signing PDFs, lists two requirements. The first is Node.js version 18 or later, written in its README as:

```
Node.js >= 18
```

The second is internet access, which applies when opening remote PDFs such as papers from arXiv.